# Comparing the three ways the pdf skill locates fields on a non-fillable form

FORMS.md, part of the pdf skill in Anthropic's anthropics/skills GitHub repository, gives Claude three methods for finding where text belongs on a PDF that lacks fillable form fields. Each produces fields.json, a list of fields with their bounding boxes.

| | Approach A | Approach B | Hybrid Approach |
|---|---|---|---|
| Method | Structure extraction into form_structure.json | Visual estimation from page images, with zoom refinement | Structure extraction plus visual estimation |
| Page keys in fields.json | `pdf_width`, `pdf_height` | `image_width`, `image_height` | `pdf_width`, `pdf_height` |
| Check if text is mispositioned | PDF coordinates from form_structure.json are used with `pdf_width`/`pdf_height` | Image dimensions match and coordinates are accurate pixels | Coordinate conversions are correct for visually estimated fields |

Approach B is the fallback for scanned or image-based PDFs in which structure extraction found no usable text labels. The Hybrid Approach, whose full heading is "Hybrid Approach: Structure + Visual", is meant for partial success, where extraction works for most fields and misses a few elements such as circular checkboxes or unusual form controls. In that case Approach A still handles whatever appears in form_structure.json. For the remainder, Claude converts the PDF to images and borrows zoom refinement from Approach B, cropping around each rough estimate to find precise positions.

All three methods lead to the same fill command:

```
python scripts/fill_pdf_form_with_annotations.py <input.pdf> fields.json <output.pdf>
```

One script serves every approach because it detects automatically which coordinate system fields.json uses and takes care of the conversion.